A community radio station's volunteer developer read a credential aloud to a colleague during a livestream test. It links the playlist servers to Claude. Nothing else seems touched: no machine, no admin login, no automation key.

The station's research preview MCP tunnel in Claude Enterprise says "Use connect tokens for this tunnel," and the spoken value was a connect token. On such a tunnel, or one showing a **Beta token**, an exposure that isn't the Beta token, a Tunnels API key, a cluster, a host or an Owner's account is handled in one of two ways. If a compromise case applies, the team follows the procedure for a compromised MCP tunnel. Otherwise it uses the standard leaked-token steps.

Those steps begin with an Owner selecting **Revoke** under **Connect tokens**, which disconnects each cluster or host using the token. The certificates and tokens get checked, and new connect tokens are deployed.